A flower wholesaler's buyer asks Claude to restock, and Claude responds with three actions. The wholesaler's developer plans a new URL that would return a list of three approvals, one per action.

Neither the URL nor the list is needed. With Inference hooks, available only to Claude Enterprise organizations, Anthropic sends the AI security server one tool call frame, `type` `"tool_call"`, that lists the calls Claude produced. A single verdict covers the whole frame, and allowing some calls while denying others isn't possible. The frame reaches the same endpoint as the prompt frame (the request carrying the conversation), with the same headers, signature and top-level fields, so the existing handler and signature check apply.

```python
if frame["type"] == "tool_call":
    calls = [b for b in frame["messages"][-1]["content"] if b["type"] == "tool_use"]
    deny = any(breaks_rule(b) for b in calls)
```

`breaks_rule` is the developer's own Python function.